**Troubleshooting Guide: Zoom Video SDK on the Web**

The `build-zoom-video-sdk-app` skill, in the partner-built Zoom plugin of Anthropic's knowledge-work-plugins repository, says to begin with its 5-Minute Runbook (RUNBOOK.md) before deep debugging. It also identifies the specific problems below.

**The media stream is undefined.** Check where `getMediaStream()` is called. It works only after the client has joined the session, and an earlier call fails silently.

```javascript
// ❌ WRONG: Getting stream before joining
const client = ZoomVideo.createClient();
await client.init('en-US', 'Global');
const stream = client.getMediaStream();  // Returns undefined!
await client.join(...);
```

Moving the `getMediaStream()` line below `await client.join(...)` fixes it.

**The SDK script is blocked.** Ad blockers block `source.zoom.us`. The skill's remedy is self-hosting: fetch `https://source.zoom.us/videosdk/zoom-video-1.12.0.min.js` with curl, save it as `js/zoom-video-sdk.min.js`, and load that local file with a script tag.

**A module script runs before the SDK exists.** Combining the CDN build with `<script type="module">` creates a race condition. The skill supplies a helper named `waitForSDK()` that polls at 100 ms intervals until the `WebVideoSDK` global is defined. If its timeout passes, 10,000 ms by default, it rejects with the error "SDK failed to load".

**OAuth or signatures cause trouble.** The `zoom-oauth` skill covers authentication flows.

**Sessions fail in the first minute.** For web pre-join diagnostics, the skill recommends using `probe-sdk` ahead of the Video SDK `join()` call to reduce such failures.